Owner and performance are two details worth requesting for each surface in a pattern consistency audit, the Claude Cowork task that finds existing uses of a design pattern and recommends one to reuse. Asking Claude for the owning team makes the audit double as a stakeholder list, since the designer needs to talk to that team either way. Asking how the surface performed turns the recommendation from taste into evidence for the design crit, meaning the design critique.